**I queued a message in a cloud session on Claude Code on the web and regretted it right away. I'm told I can pull it back. Also, a friend on the Free plan used to get "Disabled by org admin". Is that still the case?**

You were told right. In the 2.1.269 release, Claude Code on the web added taking back a queued message in a cloud session, provided Claude hasn't read it yet. Remove it from the queue, or press Esc or Up, and the text returns to the message box.

Your friend's page changed in that release too. For Free-plan users, claude.ai/code now opens the plans page with a path to upgrade, replacing the "Disabled by org admin" page that offered no way forward.